# macOS and Windows verification compared in claude-for-msft-365-install

The claude-for-msft-365-install plugin, kept in Anthropic's `anthropics/financial-services` repository, is admin CLI tooling with no build step and no server. Its `verify` skill, which drives the admin scripts and commands against an isolated fake `$HOME`, therefore deals with two families of terminal scripts.

| | macOS | Windows |
|---|---|---|
| Files | `scripts/*.sh` | `scripts/*.ps1` |
| Interpreter to test with | bash | Windows PowerShell 5.1 on a real Windows host |
| Known trap | The Bash tool runs zsh | A BOM-less file is read as ANSI |

**macOS.** The shell scripts begin with `#!/usr/bin/env bash`, yet the Bash tool runs zsh. Bash-only behaviour, such as `shopt` and glob semantics, belongs inside a `bash <<'EOF' … EOF` heredoc and should not be tested inline.

**Windows.** A `.ps1` change verified only on macOS is unverified, since macOS has no PowerShell, and the skill instructs Claude never to claim that these scripts work without a Windows run. Parsing is established first, because a file can be fine on macOS and fail to parse outright on Windows. The check tokenizes the file, then prints each error message, or `parse ok` when there are none:

```powershell
$e = $null
[System.Management.Automation.PSParser]::Tokenize(
  (Get-Content -Raw .\clear-addin-cache.ps1), [ref]$e) | Out-Null
if ($e.Count) { $e | ForEach-Object { $_.Message } } else { 'parse ok' }
```

Encoding explains how such failures arise. Windows PowerShell 5.1 reads a `.ps1` without a BOM as ANSI, so an em dash turns into mojibake (wrongly decoded text) containing `"`, which ends a string and breaks the parse. `clear-addin-cache.ps1` shipped broken in this way, and no macOS check caught it. The `.ps1` files must be pure ASCII, a rule that `scripts/check.py` enforces.